**Common Room MCP server**

The Common Room MCP server, at `mcp.commonroom.io/mcp`, is the primary data source for all skills and commands in the Common Room plugin, a partner-built plugin in the anthropics/knowledge-work-plugins GitHub repository. The server is listed in the plugin's `.mcp.json` file. It is a requirement: the plugin functions only when the server is both connected and authenticated. This sets it apart from the plugin's calendar and conversation intelligence connectors, which are optional.